**OffDeal average deal size in 2026: up or down?**

Up. Anthropic's case study on OffDeal states that in 2026 the firm's average deal size climbed from $11M to over $20M. OffDeal is an AI-native investment bank that helps founder-led businesses sell their companies, pairing bankers with software engineers and running nearly all of its AI workloads through Archie, an agent built on the Claude Agent SDK. For comparison with its earlier record, the same case study says the firm closed eight deals totaling $91M in transaction value during its first year.